**Stopping a Ralph loop: the cancel-ralph command**

The Ralph Loop plugin, kept at `plugins/ralph-loop` in the GitHub repository anthropics/claude-plugins-official, runs iterative development loops in Claude Code. A user starts a loop once with `/ralph-loop`. After that, a Stop hook in `hooks/stop-hook.sh` blocks each attempt to exit and feeds the same prompt back, all inside the current session. For ending such a loop, the plugin includes a command defined in `commands/cancel-ralph.md`, whose description reads "Cancel active Ralph Loop".

The command depends on a single file, `.claude/ralph-loop.local.md`. It takes the presence of that file to mean that a loop is active. The file also records progress: its `iteration:` field holds the number of the current iteration. To cancel the loop, the command deletes the file.

The frontmatter, the block of settings at the top of the command file, reflects this focus:

```yaml
---
description: "Cancel active Ralph Loop"
allowed-tools: ["Bash(test -f .claude/ralph-loop.local.md:*)", "Bash(rm .claude/ralph-loop.local.md)", "Read(.claude/ralph-loop.local.md)"]
hide-from-slash-command-tool: "true"
---
```

Three entries appear under `allowed-tools`, and each one names the loop file by its path. The first is a Bash entry for testing whether the file exists, the second is a Bash entry for removing it, and the third is a Read entry for its contents. The list has no general Bash entry and mentions no other path. The last setting, `hide-from-slash-command-tool`, is given the quoted value `"true"`.